Registering a server with `claude mcp add` affects what happens when Claude Code launches. After an MCP (Model Context Protocol) server is registered, Claude Code connects to it automatically at startup. For instance, once this command has been run, the server named `documents` is connected when Claude Code starts up:

```bash
claude mcp add documents uv run main.py
```